Making ICD-10 diagnosis and procedure codes available to a whole team on a Claude Team or Enterprise plan is a job for the Organization Owner. The path is Organization settings > Connectors, where the Add button lists the available connectors. Someone using Claude individually goes to the connectors directory instead and makes the connection there. In both places, the entry to look for is named ICD-10 Codes.